A small manufacturer's VM still has OpenSSL 1.1.1. Its developer, connecting a machine-maintenance MCP server to Claude, found a signing snippet that uses `-copy_extensions`, an option that exists only in OpenSSL 3.0 and later.

No upgrade is needed. The manual Docker Compose install of MCP tunnels on Claude Platform (research preview) supplies extensions through `-extfile`, which keeps signing working on OpenSSL 1.1.x. With the CA in `data/ca.crt` and `data/ca.key`, and `TUNNEL_DOMAIN` exported:

```bash
cat > data/tls.ext <<EOF
subjectAltName = DNS:${TUNNEL_DOMAIN},DNS:*.${TUNNEL_DOMAIN}
authorityKeyIdentifier = keyid,issuer
extendedKeyUsage = serverAuth
EOF

openssl req -newkey rsa:2048 -nodes \
  -keyout data/tls.key -out /tmp/server.csr \
  -subj "/CN=${TUNNEL_DOMAIN}"
openssl x509 -req -in /tmp/server.csr \
  -CA data/ca.crt -CAkey data/ca.key -CAcreateserial \
  -out data/tls.crt -days 90 \
  -extfile data/tls.ext
```

The first `openssl` command creates the key and signing request. The second signs it with the CA, producing `data/tls.crt`, the proxy's server certificate, valid for 90 days.